**Decision guide: does a newer Claude model need server configuration?**

Agents on a self-hosted Claude Managed Agents server name their models by Claude API ID, such as `claude-opus-5-6`, and the server translates that ID for whichever provider receives the model calls. When a model is newer than your server's release, the work required depends on the value of the `inference.provider` setting. Find your value below.

**Is it `anthropic` (the Claude API, the default) or `bedrock` (Amazon Bedrock)?**
You usually change nothing. The server reads the provider's model list and finds the model there. "Usually" matters: if the server hasn't found the model, saving an agent that names it fails with `model is not supported`.

**Is it `vertex` (Claude Models on Google Cloud, Google managed) or `foundry` (Microsoft Foundry)?**
Add the model to `model_id_overrides`. This step is needed even when your account uses the Claude API ID for the model. In that case, map the ID to itself.

**Is it `gateway` (a model gateway that you run)?**
Add the model to `model_map`. A newer model gets no special treatment here, because every model that you use through the gateway needs a place in `model_map`.

| `inference.provider` | Setting to edit |
| --- | --- |
| `anthropic` | Usually none |
| `bedrock` | Usually none |
| `vertex` | `model_id_overrides` |
| `foundry` | `model_id_overrides` |
| `gateway` | `model_map` |

**Did you edit a setting?**
Restart your servers. With `vertex`, `foundry` and `gateway`, adopting a newer model involves an edit, so plan for a restart. With `anthropic` and `bedrock`, a restart comes in only when you had to change something.